Priyanka runs the backend for a tutoring company whose app sends requests to Claude for thousands of students. All of that traffic comes from one organization, and she wants each request to say which student it was made for.

The User Profiles API on the Claude platform is built for this. A platform uses it to register the end customers that it serves, so that each request can name who it is for. An end customer here is the person or company on the far side of the platform, in Priyanka's case a student. She registers each one as a user profile with `POST /v1/user_profiles`, receives an ID, and sends that ID on the requests she makes for that student. Other endpoints under `/v1/user_profiles` list, get, update and delete those profiles.